**Pointing a named profile at a gateway**

To send Claude API requests through a proxy or gateway while using a named profile in the `ant` CLI, put the address in the profile's `base_url` or pass `--base-url`. Environment variables won't do it. Unless a key or token is piped to the command, `ANTHROPIC_BASE_URL` has no effect, and neither do `X-Api-Key` or `Authorization` lines placed in `ANTHROPIC_CUSTOM_HEADERS`. These rules apply whenever the command includes `--profile`.